**Q: I've been running Claude Code on Sonnet because it responds quicker. Wouldn't switching to Opus just slow me down?**

Probably not once you count the whole task. The Claude Code team at Anthropic recommends using Opus with thinking for everything in Claude Code, and they grant your point: Opus is bigger and slower than Sonnet. Their argument is about total time. Opus needs less steering from you and is better at tool use, so it is almost always faster in the end than a smaller model. They sum it up as less steering plus better tool use giving faster overall results, even with a larger model. Note that the claim is "almost always" faster, which leaves room for exceptions.